**`models` in a WorkspaceRateLimit entry**

The `models` field of a WorkspaceRateLimit entry, returned by the Claude API's List Workspace Rate Limits endpoint, is an array of the model names that the entry's limits apply to, aliases included. It is `null` when `group.type` is anything other than `"model_group"`. The array covers only the models that the workspace has access to, so two workspaces can show different lists.